Occasionally a hiking app's trail importer crashes on JSON that stops midway, and sometimes elevation lands in the distance column. The Python code parses the first piece of text in Claude's reply and maps values by position.

Three changes suit structured outputs, the feature that shapes replies to a schema, on Claude Opus 5.6. First, read the JSON from the last `text` block, because an earlier block can hold unfinished JSON. Second, look values up by key. Optional fields can come in any order, and so can every field in the input of a strict tool, one marked `strict: true`. Third, wrap the call in error handling: in the Python and TypeScript SDKs, `client.messages.parse()` can raise a JSON error.

The importer should also check the stop reason before any of this, and use a JSON output only when that reason is `end_turn`.